**The unfinished values of `status.type`**

`enrolled`, `in_progress` and `withdrawn` are the `status.type` values for a Claude Academy enrollment that isn't completed, as returned by the Admin API. `enrolled` means the member has neither started a lesson nor taken a quiz on Claude Academy. `in_progress` means they have started a lesson or taken a quiz. `withdrawn` means they withdrew from the course. An enrollment offers no finer detail such as scores, quiz attempts, time spent or lesson-by-lesson progress.